# Worked Example: Looking Up a Skill on Claude Platform on AWS

A developer whose team reaches Claude through Claude Platform on AWS has a skill ID and wants to see when that skill was last updated. The Get Skill operation, `GET /v1/skills/{skill_id}`, returns a Skill object that includes that timestamp.

On AWS the request is signed with SigV4, the AWS request-signing scheme, which curl performs through `--aws-sigv4`. The developer exports `AWS_REGION`, `AWS_ACCESS_KEY_ID`, `AWS_SECRET_ACCESS_KEY`, `AWS_SESSION_TOKEN`, `ANTHROPIC_AWS_WORKSPACE_ID` and `SKILL_ID`, then runs:

```bash
curl https://aws-external-anthropic.$AWS_REGION.api.aws/v1/skills/$SKILL_ID \
    -H 'anthropic-version: 2026-10-21' \
    --aws-sigv4 "aws:amz:$AWS_REGION:aws-external-anthropic" \
    --user "$AWS_ACCESS_KEY_ID:$AWS_SECRET_ACCESS_KEY" \
    -H "x-amz-security-token: $AWS_SESSION_TOKEN" \
    -H "anthropic-workspace-id: $ANTHROPIC_AWS_WORKSPACE_ID"
```

The region appears twice, once in the host name and once in the signing string. The access key and secret are joined by a colon in `--user`, while the session token has its own header, `x-amz-security-token`.

This command includes both of the headers that Get Skill defines, `anthropic-version` and `anthropic-workspace-id`. The endpoint types each of them as an optional string, and the AWS form of the request sends the two together.

In the sample 200 response for Get Skill, `updated_at` reads `2024-10-30T23:58:27.427722Z`, the same value as `created_at`. That sample also shows the ID `skill_01JAbcdefghijklmnopqrstuvw`, a top-level `type` of `"skill"`, and a `source` equal to `{"type": "custom"}`. The developer reads `updated_at` from the returned JSON to answer the original question.